How often will a cheaper model actually ask for a second opinion? A developer of a CAD plugin for furniture designers needs that rate to plan a coding agent in which Claude Sonnet 5.5 does the work and Claude Opus 5.5 stands by.

Claude Platform supports this through the advisor tool, and Anthropic's check of September 24, 2026, gives a small sample: one attempt on each of 20 SWE-bench Pro problems. With effort raised from its default `high` to `xhigh`, Claude Sonnet 5.5 consulted the Claude Opus 5.5 advisor on 3 problems without the advisor tool documentation's suggested coding system prompt and on 4 with it. Each consult came on one of its attempts with the most turns. At `high` it never consulted.

The developer should expect infrequent consults even at `xhigh` and measure the rate on the plugin's own tasks.